Kareem Amin, co-founder and CEO of Clay, explained his company's approach to non-technical contributors in "The Claude Code guide for startups" (August 20, 2026). He said Clay is going toward having such employees contribute, not running away from it. His reasoning: "Our take is every role is becoming an engineering role because you can build software for it… so we hire people who are tinkerers, who are interested in building."